A 45-minute pause before every turn was the only tested case in which the 1-hour prompt cache beat keep-alive requests on Claude Fable 5.2, saving about $0.12 USD over a 5-bug-report session. With 10% of turns paused, and with a 6-minute pause before each turn, refreshing the 5-minute cache through those extra requests was about 4.5% to 19% cheaper. For Claude Fable 5.2 and Claude Fable 5.1, minutes-long pauses call for the warmed 5-minute cache; near-hour pauses, with few longer, call for the 1-hour duration.